More than 30% faster output generation compared with Claude Opus 5 is the speed improvement that Anthropic claims for Claude Opus 5.5. This number is distinct from the one attached to fast mode, a separately priced research preview that runs up to 2.5x faster in Claude Code and on the Claude Platform. The 30% figure is stated as a lower bound ("more than 30% faster") for Opus 5.5 itself.